An airport wayfinding kiosk gets its identity token from a service that packs the terminal's whole layout configuration into it and leaves out any expiry time. The kiosk's backend cannot swap that token for Claude API access.

Two Workload Identity Federation limits are in play. The identity provider's JWT travels in the `assertion` field of `POST /v1/oauth/token`, and it can be at most 16 KiB. It must also contain three claims: `sub`, `iat` and `exp`. A token with no `exp` fails verification however small it is.

The fix is to move the layout data out of the token and add the missing claim, leaving a payload such as:

```json
{
  "iss": "https://id.airport.example",
  "sub": "kiosk:terminal-b",
  "iat": 1760000000,
  "exp": 1760001800
}
```

At exchange time, `iat` must not be in the future and `exp` must be in the future.